**Worked example: a lost phone on a trip abroad**

Dana is on a Max plan and uses Claude's saved logins, a beta feature rolling out gradually to Pro, Max, and Ultra plans in the US that lets Claude sign in to websites for her. Some of her logins use "Ask every time," locked with her passkey. One uses "Always allow," and she has approved a scheduled task to use it.

While she is outside the US, her saved logins disappear from view. That is expected: they can be seen and managed only in the US. Her approved scheduled task keeps signing in, and Anthropic emails her up to once a day when it does. If she wanted the task to stop before she got home, she could delete it or log out of all devices.

Then she loses the phone that held her passkey. A lost device may still be able to use saved logins, so she goes to Settings > Account and logs that phone out.

Back in the US, she checks her other devices for the passkey. Had it been on another phone, she could have selected "Use your phone" and scanned the code. It is nowhere, so she selects "Start over" in her saved logins; the sign-in card offers the same choice. The logins locked with that passkey are deleted, and this can't be reversed. Her accounts on those websites are unaffected, though Claude may still be signed in to sites it had already entered. Anthropic sends an email when she selects "Start over," as it also does whenever a passkey is set up for her logins.